**Separation of concerns in MCP applications**

Separation of concerns in a Model Context Protocol (MCP) application divides the work with resources into two parts. The MCP client handles communication with the MCP server. The application logic focuses on how to use the returned resource data effectively, for example by including a fetched document in a prompt sent to Claude. Dividing responsibilities along this line keeps the code clean.